A nonprofit's finance script asks for a full month of Claude costs, split by both the code on each project and the code on chats. Either split alone returns the month, but together they give a `400` error.

```
group_by[]=tags.claude_project[cost_code]
group_by[]=tags.claude_apps[cost_code]
```

In Claude Platform's Usage and Cost Analytics API (beta, header `analytics-usage-cost-2026-08-24`), `tags.claude_apps[<key>]` includes chat and session tags. Pairing it with any other tag, project tags included, applies the limits for grouping with another dimension. The longest range drops to 3 days, and `1h` and `1m` buckets aren't supported. The script needs to cover the month in windows of at most 3 days.

Two counts also matter. Both kinds of tag count toward the limit of five tags, so the request above uses two. Neither kind counts toward the limit of five dimensions in `group_by`.